A property-management company's maintenance ticket server is reachable by Claude through a Claude Enterprise MCP tunnel. The developer has just confirmed that the server certificate's private key may have been exposed, and wants the tunnel's connections closed right now. She also asks whether it can be switched back on next week.

Archiving closes the connections, and it is an Owner's job. The Owner goes to **Organization settings > Tunnels** at claude.ai/admin-settings/tunnels, opens the tunnel's three-dot menu and selects **Archive**. Then the Owner tells the engineer who runs the tunnel stack. A tunnel that is already archived needs no second pass.

The answer to her second question is no. An archive is permanent, and the company will add its connectors again afterward using new URLs. The compromise response replaces the tunnel, so the team should expect that setup work.